A home-renovation planner's generic retry wrapper resends any failed Claude API call unchanged. For a 400 about Claude's earlier reasoning not matching the history, the retries are refused too. A patch that recovers one request leaves the next one failing.

That 400 comes from preserved thinking, which checks that the conversation before a replayed `thinking` block is unchanged. Resending the refused body is the wrong response. Retry once with the beta header `anthropic-beta: thinking-binding-controls-2026-08-01` and this setting inside the `thinking` object:

```json
"block_binding": {
  "prefix_mismatch_behavior": "drop_block"
}
```

The value drops the invalid blocks so the request can succeed. Then save that choice with the session itself, so every later request in it sends the header and setting too. It has to survive a restart of the app.